The `virtual-agent/web` skill in the partner-built Zoom plugin covers two ways to launch chat with the Zoom Virtual Agent web SDK: by campaign or by entry ID. It states a conditional preference between them among its hard guardrails: "Prefer campaign embed over entry ID when minimizing user friction is a priority." The preference is tied to that condition. The plugin is published in Anthropic's knowledge-work-plugins repository on GitHub.